# Design note: checking platform support feature by feature

A team building a long-running computer use agent has to choose where to call Claude. Model availability and feature availability follow separate lists, so the design compares them individually.

| Platform | Claude Fable 5.2 | Message threads (beta) |
|---|---|---|
| Claude API | Listed | Listed |
| Amazon Bedrock (`bedrock-runtime`) | Listed | Not listed |
| Claude Platform on AWS | Listed | Listed |
| Claude Models on Google Cloud (Anthropic managed) | Listed | Listed |
| Claude Models on Google Cloud (Google managed) | Listed | Not listed |
| Claude in Microsoft Foundry | Listed | Listed |

**Model.** Claude Fable 5.2 (`claude-fable-5-2`) is the candidate. Claude Mythos 5.2 is an option only for an organization verified through one of Anthropic's verification programs, for example the Cyber Verification Program.

**Conversation state.** Message threads are a Messages API beta in which the server keeps the conversation and the client sends just the new messages on later requests. Agent loops get smaller payloads and a lower time to first token. The beta header is `message-threads-2026-08-12`. Because a thread expires 5 minutes after its last request and is deleted within 1 hour of its last use, the design does not treat a thread as lasting storage.

**Computer use.** On Claude Fable 5.2 and Claude Mythos 5.2, Amazon Bedrock is the single platform where the earlier `computer_20251124` tool does not return a 400 error. An agent that used that tool on Bedrock would fail on those models after moving to any other platform, so the design adopts the computer use toolset.